When one existing Zoom Phone monitoring group has to be deleted, edited or looked up, its ID goes at the end of the path, giving `/phone/monitoring_groups/{monitoringGroupId}`. Deletion uses the DELETE method and carries the operation ID `deleteMonitoringGroup`. Editing uses PATCH, which the Zoom Phone API calls `updateMonitoringGroup`. A lookup by ID uses GET and goes by the name `getMonitoringGroupById`.